**Q: If a client's private equity sleeve drifts past its band, I take it the review notes that as context and doesn't draft a trade against it?**

That's how it works. The `portfolio-rebalance-review` skill in Claude for Financial Advisors treats a breach in an illiquid sleeve as a commitment-pacing signal, not a trade instruction, because it can't be traded back. Claude surfaces it as context rather than generating a change against it. Positions are flagged when they exceed the rebalancing band, by default ±5% absolute or the firm's stated band, and Claude asks if that is unknown. Illiquid sleeves (private equity, venture, real assets) typically carry a wider band than liquid ones, so Claude uses what the IPS (investment policy statement) specifies and asks if it doesn't distinguish.